**Resolving AWS credentials on every Claude Code request**

Claude Code keeps an in-process cache of the credentials it gets from the AWS default credential provider chain. You can disable that cache so the chain is resolved again for each API request. If your profile is SSO-backed, expect a call to IAM Identity Center for credentials on every single request once the cache is gone. The setting that does this is `CLAUDE_CODE_SKIP_AWS_CRED_CACHE`, with the value `1`.